# Worked example: two incident subscriptions over MCP Events push delivery

An on-call agent uses the MCP Events extension (SEP-3415, Final, created 2026-10-05, describing the design as accepted). Its client SDK opens two `events/stream` requests for `incident.created`: subscription A with `{"severity": "P1"}` and subscription B with `{"service": "checkout"}`.

**09:00, a P1 incident hits checkout.** Both streams deliver an occurrence like this:

```jsonc
{
  "eventId": "evt_001",
  "name": "incident.created",
  "timestamp": "2026-02-19T09:00:00Z",
  "data": { "...": "..." },
  "_meta": { "...": "..." },
}
```

`eventId`, `name`, `timestamp` (ISO 8601, the moment the event occurred) and `data` are mandatory. The client can check `data` against `payloadSchema`, but not `_meta`, an optional object set aside for protocol and extension metadata that the schema does not cover.

The client keeps both copies. A subscription is its `name` plus `arguments`, and deduplication stops at that boundary, so `evt_001` on A and on B is not a repeat. A second `evt_001` on A would be discarded, whichever delivery mode brought it.

**10:30, the server adds an optional field.** The client had opted in to list changes and receives `notifications/events/list_changed`. As with `notifications/tools/list_changed` and `notifications/resources/list_changed`, it SHOULD call `events/list` to refresh its registry, and it does.

**14:00, the server retypes a payload field in place.** Both streams end with `notifications/events/terminated` and an `Unsupported` error whose `data` is `{"feature": "payloadSchema", "reason": "schema_changed"}`. The error is not `Forbidden`, since the principal has the same access as before. The SDK raises no authorization failure. It fetches `events/list`, reads the new descriptor and resubscribes A and B against it.